**What values can `oauth_scope` take on an Anthropic federation rule?**

*Filling in the rule now and not sure what the field even controls.*

In Workload Identity Federation, the rule's `oauth_scope` determines which Claude API endpoints the minted access token can call. The scopes are:

- `workspace:developer`: all non-administrative endpoints in the rule's workspace.
- `workspace:inference`: the inference endpoints in the rule's workspace.
- `workspace:manage_tunnels`: the MCP tunnels API.
- `org:admin`: the Admin API, apart from a few requests.
- `flagged_messages:read`: the Safety Cases API endpoint that reads a flagged message.

Pick the one that covers the endpoints your workload calls. A request to an endpoint outside the token's scope returns HTTP 403.